Bash sandboxing limits the shell commands Claude runs in Claude Code, but programs you configure in Claude Code can still run with the same access you have on your computer. Examples are command hooks, local MCP servers, plugin LSP servers and monitors, mods, your status line command, and your `apiKeyHelper` script. Turning the sandbox on therefore doesn't confine these programs' file writes or network connections.